**Worked example: choosing credentials to change a service account's workspaces**

Suppose an administrator working with the Claude API wants to attach one workspace to a service account and detach another. She holds an Admin API key and wonders whether it will do the job.

Her first task corresponds to the organization endpoint called "Add Workspace To Service Account":

```
POST /v1/organizations/service_accounts/{service_account_id}/workspaces
```

Her second task corresponds to "Remove Workspace From Service Account":

```
DELETE /v1/organizations/service_accounts/{service_account_id}/workspaces/{workspace_id}
```

For the POST, the only placeholder she fills in the path is `{service_account_id}`. The DELETE asks for that value plus `{workspace_id}`, the identifier of the workspace she is detaching.

The key she already holds is the wrong credential for both tasks. Admin API keys are not accepted by the add endpoint or by the remove endpoint, and the same exclusion applies to the related endpoint that lists a service account's workspaces. What these endpoints require is an OAuth access token with the `org:admin` scope.

Two routes lead to that token. She can log in with the scope named explicitly:

```
ant auth login --scope org:admin
```

Alternatively, the token can come from a workload identity federation rule, a feature often shortened to WIF and covered in Anthropic's guide "Manage WIF with the Admin API". Once she has an `org:admin` token from either route, she holds the credential that both the POST and the DELETE call for.